"Remote Control disconnected" and "Can't reach" are messages that appear at claude.ai/code or in the Desktop app. Both mean that your browser or app lost contact with Claude Code on your computer, where a Remote Control session actually runs. They describe the connection only: neither says whether Claude, or a subagent you were watching, is still working on that computer. To find out, and to pick the right way to reconnect, look at the state Claude Code is in on the computer itself.